How long an event is followed after it appears, such as 1 week or 2 months, is one thing a trial protocol should state. It should also explain how adverse events and serious adverse events are found and tracked until they resolve or are considered stable, with procedures and monitoring tools matching Section 8.2 (Safety and Other Assessments). In FDA-Clinical-Protocol-Template.md, from the clinical-trial-protocol skill in Anthropic's anthropics/healthcare repository, this content belongs in 8.3.4, Time Period and Frequency for Event Assessment and Follow-Up.